By default, a Claude Code HTTP hook's own `allowedEnvVars` list decides which environment variables it may place in request headers. A settings file can add a second requirement. The example below limits covered hooks to `MY_TOKEN` and `HOOK_SECRET`, and a hook still has to list either name itself before using it.

```json
{
  "httpHookAllowedEnvVars": ["MY_TOKEN", "HOOK_SECRET"]
}
```

The array of names under `httpHookAllowedEnvVars` is merged across settings files before Claude Code checks a variable against it.